The siege skill of the math-proof plugin for Claude Code supplies fixed texts for its judge briefs and worker prompts, and it tells the orchestrating Claude to send them verbatim. The only substitutions are DIR, which stands for the run directory's absolute path, and the other bracketed slots, which take the values named for them. The skill forbids adding encouragement, hints, opinions about the problem, deadlines or summaries of results to any brief or prompt.